# How to run the Token Weather mod in Claude Code

Token Weather is a Claude Code mod (a plugin with a hooks module that draws its own UI) from the anthropics/claude-code-playground repository. It shows how full the context window is, as a weather forecast, in a band above the prompt.

**Before starting.** The mod needs Claude Code 2.1.287 or later, where mods load by default. It was built and tested on 2.1.280, and `claude plugin validate` passes on 2.1.285. A terminal is also required, because the `AbovePrompt` component that holds the band is drawn on the terminal surface only. There are no environment variables to set and nothing to configure.

**Step 1.** Clone the repository and move into the mods folder:

```bash
git clone https://github.com/anthropics/claude-code-playground.git
cd claude-code-playground/claude-code/mods
```

**Step 2.** Check the plugin:

```bash
claude plugin validate ./token-weather
```

**Step 3.** Load it for a single session:

```bash
claude --plugin-dir ./token-weather
```

As an alternative to step 3, install it from the local marketplace in the same folder:

```bash
claude plugin marketplace add ./
claude plugin install token-weather@claude-code-playground-mods --scope user
```

**Step 4.** Work as normal. The band updates after each turn.

Running the mod involves no model call of its own. It gets its figures from `$.session.usage()`, and that call is free because the mod asks for no breakdown and so sends no token-count request. The values match the Claude Code status line's `total_input_tokens`, `context_window_size` and `used_percentage`.